While planning a bridge-inspection report writer, a civil-engineering firm's developer assumes there is a trade-off: use Anthropic's strongest models and have Anthropic hold the conversations, or have nothing held and settle for other models.

Enterprise Frontier Safeguards (EFS), in beta on Claude Platform, is built for this case. It provides Zero Data Retention (ZDR) to eligible organizations that use Claude's most capable models. Anthropic doesn't retain the prompts and responses, and Sealed Safety Data is written to storage that the organization owns. The firm takes on two parts, both included in EFS: customer-owned storage, and review of Safety Cases by people at the firm. To proceed, it needs Anthropic to confirm eligibility, then follows the EFS setup guide for its platform. A workspace left on Anthropic-managed storage isn't on EFS, since Anthropic stores encrypted copies of its prompts and responses.